**Briefing: jurisdiction in the ai-governance-legal triage skill**

*Subject.* How the `use-case-triage` skill in Anthropic's claude-for-legal ai-governance-legal plugin treats an AI proposal that reaches people in more than one jurisdiction.

*The question Claude asks.* The skill has Claude ask two things: who is affected, and where those people are. The categories it offers are employees, customers, the general public and specific groups. The location that matters is where the affected people are, and not just where the company is.

*What Claude checks.* The plugin's practice profile, a CLAUDE.md file describing the company's governance positions, contains a `## Regulatory footprint` section. Claude checks the proposal against every regime listed there rather than only the primary one, and flags conflicts between them.

*Conflicts the skill gives as examples.*

- "APPROVED under US law, but triggers EU AI Act Article 27 FRIA if EU residents are affected — confirm whether any affected individuals are in the EU."
- "Standard tier under your governance framework, but NYC LL144 requires a bias audit if used for hiring decisions affecting NYC residents."
- "Low risk under Australian AI Ethics Framework, but may be high-risk under the Colorado AI Act if Colorado residents are affected."

Each example turns on a condition about the affected residents, which is why the question about their location comes first.

*How a conflict is resolved.* According to the skill, a use case that crosses jurisdictions gets the strictest applicable treatment, not the most convenient one. A favourable result under one regime does not settle the classification when another applicable regime asks for more.